**I copied the system prompt from Anthropic's orchestration mode example and it never mentions subagents. Did I grab the wrong string?**

You have the right one. The top-level system prompt in this Claude API Python example is generic:

```python
SYSTEM_PROMPT = (
    "You are a helpful general-purpose agent. Answer the user's request directly."
)
```

It says nothing about orchestration mode, the session switch that makes parallel subagent fan-out the default. Whether the mode is on or off reaches the model only through mid-conversation system messages: one when it starts, a short refresher every several turns, and one when it ends. Because the top-level `system` field never changes, the cached prefix survives each toggle. You need a model and platform that support mid-conversation system messages for this to work.